**Q: What is `/build-zoom-contact-center-app`, and when is it supposed to be used?**

It is the slash name of `build-zoom-contact-center-app`, a reference skill for Zoom Contact Center. The skill belongs to the partner-built Zoom plugin in the anthropics/knowledge-work-plugins GitHub repository, and its file is `partner-built/zoom-plugin/skills/contact-center/SKILL.md`. The Zoom plugin is a Claude plugin for planning, building and debugging Zoom integrations.

The skill is meant for use after routing to a contact-center workflow. From that point it supports implementing app, web or native integrations, handling engagement context and state, working with campaigns or callbacks, and troubleshooting version drift. It describes itself as background reference for Zoom Contact Center integrations across app, web and native mobile surfaces.